On release days, a surf-forecast service lands several merges in quick succession, and its deploy jobs overlap. The maintainer assumed the tool would block a second run, since it once did so when he started it twice on his laptop.

That protection is narrow. `ant apply`, the `ant` CLI command (1.30.0 or later) that syncs Claude API resources with files, stops a second run only when the same user starts both on the same machine with the same lockfile. Runs should happen one at a time, so CI has to queue them itself.

Two GitHub Actions settings handle it:

```yaml
jobs:
  apply:
    concurrency: ant-apply
    steps:
      - uses: actions/checkout@v5
        with:
          ref: main
```

`concurrency: ant-apply` serializes the jobs. Checking out `ref: main` gets the tip of the branch, so a queued run starts with the previous run's commit of `claude-lock.json`, the file that records resource IDs.